Cloud environments in Claude Code configure three things for cloud sessions: network access, environment variables, and setup scripts. Cloud scheduled tasks (formerly routines, in research preview) have an environment among their settings. To change it, go to the task's detail page, open the menu next to its name, select **Edit**, and use the cloud environment selector. If the selector reads **Unavailable environment**, that environment was archived or is no longer available to your account.